**I'm new to this. I can't find where to set the plugin's name or description when I create it, and the scan result in my response is empty. Did I do something wrong?**

Both are expected. With `POST /v1/organizations/plugins` in the Plugins API (Claude Enterprise organizations only), the plugin's `name`, `display_name`, `description` and `manifest_version` are taken from the files you upload. To change them, edit those files before uploading.

The scan verdict is simply not ready yet. When content scanning is on, the create response reports the scan as still running:

```json
"content_scan": { "status": "processing", "assessment": null, "reason": null }
```

The verdict arrives asynchronously, after the create call has returned, so read the plugin again later to see it.